**The value list after a switch to Any value**

Switching a project tag key to **Any value**, which an organization owner does in claude.ai, does not delete the key's list of values. The list is kept, although the Claude Admin API (project tags beta) doesn't return it. The hidden list still has an effect: values that are archived on it stay refused.